**I want just one big job in Claude Code fanned out to lots of agents, without touching my effort setting. Also, do those agents bypass my permissions?**

Include the keyword `ultracode` in the prompt you type. That task runs as a dynamic workflow, a script Claude writes to orchestrate many subagents, and the session's effort level stays as it is:

```text
ultracode: audit every API endpoint under src/routes/ for missing auth checks
```

Claude Code highlights the keyword in your input. Plain wording such as "use a workflow" or "run a workflow" works too, because a direct request counts as the same opt-in.

Permissions aren't loosened. The keyword only chooses how Claude structures the work, and the agents' tool calls go through the same permission checks and sandboxing as any other tool call in the session.